**`./workshop check`**

`./workshop check` is the setup verification command of the Agent SDK Workshop (`anthropics/agent-sdk-workshop`), the hands-on materials for the Claude Agent SDK for Python. It verifies three things before a participant starts: the Python version, the API key and the SDK. It is also the first step to take when something breaks, since it catches most setup issues.

```bash
./workshop check
# Windows: python workshop check
```